**Why Claude Code exports `<REDACTED>` in place of response text**

Seeing `<REDACTED>` where Claude's reply should be is the default for Claude Code's OpenTelemetry export. To get the actual text, start Claude Code with response logging on:

```bash
export OTEL_LOG_ASSISTANT_RESPONSES=1
claude
```

Leaving the variable unset hands the decision to `OTEL_LOG_USER_PROMPTS`. Long replies are cut off at the content limit, 60 KB by default. The character count is reported in `response_length`, and the text itself is in the `response` attribute of the `claude_code.assistant_response` event.